# Timeline: what `opus` meant in each Claude Code release

An alias in Claude Code is a short name that stands for a model version, and the version has depended on both the release and the provider. This timeline follows `opus` and the names tied to it.

| Claude Code version | What changed |
| :- | :- |
| Before v2.1.154 | `opus` was Opus 4.7 on Claude Platform on AWS, and Opus 4.6 on Amazon Bedrock and Google Cloud's Agent Platform. |
| v2.1.154 | The Anthropic API moved to Opus 4.8. |
| v2.1.207 | Claude Platform on AWS, Amazon Bedrock, and Agent Platform moved to Opus 4.8. |
| v2.1.219 | All four of those providers moved to Opus 5. |
| v2.1.280 | The same four moved to Opus 5.5. |
| v2.1.321 | `best` began resolving to the same model as `opus`. |
| v2.1.352 | In Claude apps gateway sessions, `opus` and `sonnet` began resolving to versions the gateway sets. |
| v2.1.354 | `opus` moved to Opus 5.6, in Claude apps gateway sessions only after the gateway offered it. EU and Asia Pacific regions on the Amazon Bedrock Invoke API could keep Opus 5.5. |

Two rows need more detail. Release v2.1.280 also changed `default`, which became Opus 5.5 on subscription plans and the Anthropic API. Earlier versions had used Sonnet on the Pro and Team Standard plans.

Before v2.1.321, `best` was not tied to `opus`. It used the model that the `fable` alias resolved to, where Fable was available. A command such as `--model best` could therefore select a Fable model on an older client and an Opus model on v2.1.321 or later.